A computer science student spots a JavaScript file among the skill's templates and assumes it is a catalog of ready-made effects to choose from. In Anthropic's algorithmic-art skill, in the anthropics/skills repository, `templates/generator_template.js` has a different job. It is a reference for p5.js best practices and code structure principles, showing how to organize parameters, use seeded randomness and structure classes. The skill says plainly that it is "NOT a pattern menu": Claude is to use its principles to build unique algorithms. The file is also not a model for how to package the result. Claude embeds algorithms inline in the HTML artifact and does not create separate .js files, which keeps each artwork a single self-contained page.